**What type goes into the `Properties` dictionary?**

*Hi all, I'm describing a parameter for a Claude tool in C#. I was going to drop a plain string like "string" into `Properties`, but that feels too easy. What belongs there?*

Each value is a `JsonElement`. For the Claude C# SDK's tool runner (beta), `InputSchema.Properties` is a dictionary from parameter name to a small piece of JSON schema. The documented way to build that piece is to pass an anonymous object to `JsonSerializer.SerializeToElement`, from `System.Text.Json`. Mandatory parameters are then listed by name in `Required`.

```csharp
InputSchema = new InputSchema
{
    Properties = new Dictionary<string, JsonElement>
    {
        ["location"] = JsonSerializer.SerializeToElement(
            new { type = "string", description = "The city and state, e.g. San Francisco, CA" }
        ),
    },
    Required = ["location"],
},
```